Two colleagues ask different questions about Claude Sonnet 5.5. One wants the safety evaluations and the deployment decisions; the other wants the wording of the prompt that the model uses on claude.ai and in the Claude apps. They need different links. The first colleague should read the system card at https://www.anthropic.com/document/claude-sonnet-5-5-system-card, while the second should open the system prompt page at https://platform.claude.com/docs/en/release-notes/system-prompts/claude-sonnet-5-5.